**How client and server spans link for Sessions API calls**

The `traceparent` header on a Sessions API request decides where the Claude API's `SERVER` span attaches in OpenTelemetry. For a request sent by the Anthropic SDK, the header refers to the SDK's `CLIENT` span, so the childless API span nests under it. A request lacking the header yields an API span with no parent. The SDK span in turn attaches to the application's current span at call time, if one exists. Both spans are named `anthropic.sessions.<method>`.